Two marketplace teams share one question. Dana's team wants to see which plugins launch unpinned packages at startup but not block contributors yet; Ravi's team wants such plugins rejected outright.

Both can use the static pin check of the scan-plugins action from anthropics/claude-plugins-community. It spots MCP servers started through a runner such as `npx` with a floating package spec like `@latest`. Detection is always on: each floating server gets a `::warning`, the step summary has an `Unpinned auto-exec` column, and the `scanned` and `pin-scanned` outputs carry `unpinned_autoexec_runtime` and `unpinned_autoexec_specs` fields. Severity is per-consumer. Dana keeps the default, which only annotates. Ravi adds the input below, which makes any non-waived floating launcher fail the job:

```yaml
        with:
          fail-on-unpinned-autoexec: true
```